# Should you preinstall the programs for Claude Desktop SSH remote sessions?

An SSH remote session needs two programs on the host: Claude Desktop's remote server and Claude Code. By default, both run from the home directory of each SSH user. The alternative is to preinstall them and set `sshHostProgramsPreinstalled` to `true`. Claude Desktop then uploads neither one and runs both from `/usr/libexec/claude-desktop-ssh`, which root owns.

**Preinstall when:**

* Hosts don't run programs from home directories, for example because of a `noexec` mount or an application allowlist.
* Your policy has root install programs.

**Hold off when:**

* Devices run an older app. The key requires Claude Desktop 6.6395.0 or later, or 6.6395.1 or later on a Mac.
* Users connect to macOS or Windows hosts. With the key on, Claude Desktop refuses every host that isn't Linux.
* Some Linux hosts have no version that Claude Desktop accepts, since it refuses those too. A remote server that is already running on a refused host continues, along with the work under it, but a device with the key on can't connect to it.

**Preinstalling won't help when:**

* The home directory isn't writable. It still stores the remote server's socket, token, and log, the uploaded files, and the synced plugins with their programs.
* The goal is to get plugin programs running. They stay in the home directory, where a `noexec` mount or an allowlist can block them.
* You want a security boundary against the SSH user's account. The key places no restriction on other code that runs under that account.